The `check:seps` CI job has gone red on a contributor's new proposal in the Model Context Protocol (MCP) specification repository, and her file still starts with `0000`.

A Specification Enhancement Proposal (SEP) takes its number from its pull request. For PR #1850, she renames the file to `seps/1850-<slug>.md`, updates the header, and runs:

```
npm run generate:seps
```

Without that step, `check:seps` fails. She then retitles the pull request:

```
sep(SEP-1850): <description>
```

A follow-up commit is enough for these edits, with no amend or force-push. The number keeps working afterward: later pull requests about this SEP keep `SEP-1850` as their scope and link to the SEP in their description.